A two-person studio is adding talking characters to an adventure game, with dialogue generated by Claude Sonnet 5.5. The lead developer wants to know how the model was tested for safety before release and what was decided about shipping it. He has been piecing together an answer from forum posts and from a few provocative prompts of his own.

The document that answers his question is the Claude Sonnet 5.5 system card. It records two things for that model: the safety evaluations and the deployment decisions. He can open it at https://www.anthropic.com/document/claude-sonnet-5-5-system-card.

Two details help him find the right document. The system card is hosted on www.anthropic.com, while the Claude Platform developer documentation is on platform.claude.com. It is also different from the similarly named system prompt, which is the set of instructions Claude Sonnet 5.5 uses on claude.ai and the Claude apps.